**Briefing: Section's View of the AI Skills Gap**

**Subject.** Section is an AI workforce transformation company and the subject of an Anthropic customer case study. This briefing covers the problem that Section says it addresses, its services, its internal results and its stated targets.

**The problem as Section states it.** COO Taylor Malmsheimer put it this way: "AI is crashing into the workforce, but the workforce isn't ready. According to our data, less than 10% of workers are AI-proficient." The proficiency figure is drawn from Section's own data.

**The services.** Since pivoting to AI upskilling in early 2023, Section has evolved to offer companies help in three areas: building AI transformation plans, upskilling the workforce on AI, and redesigning high-impact workflows so that they leverage AI.

**Internal results.** Section's transformations start with a fully AI-powered workforce of its own. The case study reports that 82% of Section's team members used Claude, compared to a 5% benchmark for the overall workforce. It also reports that 50% of the team reached productivity gains of 10% or more.

**Keeping the numbers apart.** The "less than 10%" figure is about AI proficiency among workers. The 5% figure is the overall workforce benchmark that the case study sets beside Section's 82% adoption of Claude. The "at least 10%" figure is the size of the productivity gain that half of Section's team achieved.

**Targets.** When the case study was written, Section planned to upskill 100,000 employees on AI that year and one million in the year after. These numbers were plans, not completed results.